A pub-quiz builder reads its model ID from a config file that several teammates edit. The maintainer wants a startup check that refuses any model unable to pick up an unfinished turn.

That ability is Resumable Messages, a beta with the header `resumption-2026-10-08`. The check can compare the configured ID against the 14 supported models:

- **Haiku:** `claude-haiku-5-5`
- **Sonnet:** `claude-sonnet-5`, `claude-sonnet-5-5`, `claude-sonnet-5-6`
- **Opus:** `claude-opus-4-8`, `claude-opus-5`, `claude-opus-5-5`, `claude-opus-5-6`
- **Mythos:** `claude-mythos-5`, `claude-mythos-5-1`, `claude-mythos-5-2`
- **Fable:** `claude-fable-5`, `claude-fable-5-1`, `claude-fable-5-2`

Matching on the family name alone is too loose, because support is listed per model version. The Haiku family has a single entry, `claude-haiku-5-5`, and `claude-opus-4-8` is the only version 4 model on the list. The check should compare full model IDs.